A team budgeting for a Claude Code productivity dashboard does not need to set money aside for the metrics feed itself, provided it is a Claude Console organization on the Claude API. The thing to confirm is access rather than price, since the organization must have access to the Admin API. With that condition met, the free feed of daily sessions, commits, and pull requests is the Claude Code Analytics API.